During code review, Ingrid noticed that a teammate's client let any tool through unchecked as long as the tool labelled itself harmless. The tools were defined with `tool()` from the TypeScript Agent SDK, and the labels were their annotations.

Those labels have the type `ToolAnnotations`, which is defined in `@modelcontextprotocol/sdk/types.js` and passed through `extras.annotations`, the `annotations` field of the last argument to `tool()`. It has five fields: `title`, `readOnlyHint`, `destructiveHint`, `idempotentHint` and `openWorldHint`. For example, a search tool can pass `{ annotations: { readOnlyHint: true, openWorldHint: true } }`.

Every one of these fields is an optional hint about the tool's behavior, and clients should not rely on them for security decisions. Ingrid kept the annotations as descriptions and asked her teammate to stop using them as the basis for letting calls through.